`thinking_binding`, a setting under `inference`, keeps a model's earlier thinking when a self-hosted Claude Managed Agents server calls a model gateway in the `anthropic-messages` format. It has a prerequisite: the gateway must forward the `anthropic-beta` header and the `thinking.block_binding` request field. Verify that before you set the value to `true`, because turns can fail without it.

```yaml
inference:
  provider: gateway
  thinking_binding: true
  gateway:
    url: "https://llm-gateway.example.com/v1/messages"
    format: anthropic-messages
    model_map:
      claude-sonnet-5: "corp-claude-sonnet"
```